**We're on the Build tier with three Message Batches of 100,000 requests each just submitted to Claude. Can a fourth go in right now?**

Not while all of those requests are still waiting. The Message Batches API limits how many batch requests can be in the processing queue at the same time, and the Build tier maximum is 300,000. A batch request is one part of a Message Batch, and each one counts individually, so three batches of 100,000 fill the queue. Room opens as the model works through them, because a batch request stays in the queue until the model has successfully processed it. The cap is 200,000 on the Start tier and 500,000 on the Scale tier, and it is shared across all models.